**Q: Since the Bitly plugin appears in the Claude marketplace, Anthropic has verified that its tools work properly, right?**

No. The Bitly plugin's page in the Claude marketplace carries a warning that says otherwise: "Only use plugins from developers you trust." It goes on to explain that Anthropic does not control which tools developers make available. Anthropic also cannot verify that those tools will work as intended, or that they won't change. Being listed in the marketplace is therefore not a guarantee from Anthropic about the Bitly plugin's behavior, and the warning asks you to decide whether you trust the developer before using the plugin.